**Out-of-order calls to a refund tool**

An agent built on `claude-opus-5-6` starts a slow eligibility check and, before that check has passed, calls the refund tool. This ordering is possible because nothing makes Claude sit idle while the check is pending. The correct response is a refusal, repeated for as long as the application's own records lack a pass. Deploys and payments need identical handling. The ordering comes from async tools, the Messages API feature in which a call is first answered as running and completed by a later result.